Each product team at a fitness equipment maker has its own member account in AWS Organizations. The team behind the workout coaching app calls Claude in Amazon Bedrock, and its manager wants long-lived keys rejected for the whole account, including for people who join next quarter.

A service control policy (SCP) fits. The policy holds two Deny statements for long-term bearer tokens (Amazon Bedrock API keys): one on `bedrock-mantle:CallWithBearerToken` and one on `bedrock:CallWithBearerToken`, each applying when the endpoint's condition key equals `LONG_TERM`. Attached to the member account as an SCP, it blocks the tokens of all IAM users in that account, existing and new. This matters because the Amazon Bedrock console makes a new IAM user per long-term token, and a policy attached to one user misses those. The SCP blocks use of the tokens, not their generation.